**Deciding whether concatenation code is needed at all**

An editor that previews a file while Claude writes it through a tool call needs each fragment as it arrives and the complete input at the end. These are separate concerns in Claude Messages API streaming. The preview code can respond to every `partial_json` fragment and never join them, as long as the Anthropic SDK in use does the joining. Writing the concatenation by hand makes sense in two cases: the SDK offers no such facility, or the application wants full control over assembly. The SDK facility that does the joining is the accumulator helper.